Carla's handler for one-click linking from Claude to her payroll product saves whatever issuer URL arrives, on the reasoning that an administrator already approved it.

Approval isn't enough in express admin setup for Enterprise Managed Auth (Claude Team and Enterprise plans). On every call, the setup endpoint checks that:

* The token carries `ema_issuer:manage`.
* The approver administers the workspace, the customer's tenant.
* No other customer's workspace has registered the issuer.
* The issuer passes her admin settings checks.

It accepts Claude issuer URLs, which use `https`, the exact host `identity.anthropic.com`, and the path `/issuers/<issuer-id>`. If the workspace has single sign-on set up, it also accepts the issuer URL of the identity provider account the workspace signs in through. Any other issuer is refused, even with an administrator's approval. To refuse, Carla changes nothing and returns a `4xx` status with `error` and `error_description`.